**Q: What work does the `setup` container actually do in a Claude Platform MCP tunnel, and which flags does it run with?**

It automates provisioning on the programmatic access path of MCP tunnels, which are in research preview. After authenticating through Workload Identity Federation, the setup component fetches the tunnel token, generates a CA and a server certificate, and registers the CA with Anthropic.

In the reference Docker Compose file it runs the `init` command with three flags:

```yaml
entrypoint: ["/setup"]
command:
  - init
  - --api-url=https://api.anthropic.com
  - --output=dir:/data
  - --token-version=1
```

`--output=dir:/data` sends the results to `/data`, which is mounted from `./data` on the host. You start it with `docker compose run --rm setup`. This path requires an OIDC identity provider on the host, such as a cloud VM metadata server or SPIFFE.